Seven buckets by default and 31 at most: these limits match the length of a week and of the longest month. They belong to the granularity that Claude Platform's legacy Usage and Cost API intends for weekly and monthly reports. A Claude Console organization selects it on `/v1/organizations/usage_report/messages` by passing the value `1d`:

```text
bucket_width=1d
```

Calls need Admin API credentials. The Usage and Cost Analytics API, which is in beta, is where Anthropic directs new integrations.